Oksana translates books and has a Claude Pro plan. Her glossary service published the URL of its remote Model Context Protocol (MCP) server, and she has been copying terms into chats by hand. On Free, Pro, Max, and Ultra plans she can add it to her own account as a custom connector (Free allows one):

1. Open the Connectors directory at claude.ai/customize/connectors.
2. Select **Add**, then **Add custom connector**.
3. Enter the URL, and a name if asked, then click **Continue**.
4. Check the name and sign-in settings, keep **Detected** options unless the server's documentation says otherwise, and enter any credentials.
5. Click **Add**.
6. Click **Connect** if shown, and sign in if the server asks.

Because custom connectors reach unverified services where Claude can act, she should read the security and privacy guidance first.